# Decision guide: web fetch or browser use for getting page content to Claude

Both the web fetch tool and the browser use tool can put web content in front of Claude, and their cost profiles on the Claude API differ. Three questions frame the choice.

**What is paid before any page is read?** Declaring `browser_toolset_20260801` with its default members adds about 6,600 input tokens to a request: about 6,670 on Claude Sonnet 5 and about 6,610 on the other supported models. That figure includes the member tool definitions and the tool use system prompt. Web fetch comes at no additional cost beyond standard token charges.

**What is paid as content arrives?** With web fetch, you pay standard token prices for the fetched content that becomes part of the conversation context. Expect about 2,500 tokens for an average 10 kB webpage, 25,000 for a 100 kB documentation page and 125,000 for a 500 kB research paper PDF. Browser use follows standard tool use pricing: screenshot and zoom images in tool results are billed as image input, and text results such as page text, accessibility trees, and console or network entries also consume tokens.

**Which controls limit the spend?** For web fetch, set `max_content_tokens` so that an unexpectedly large document cannot consume excessive tokens. For browser use, disabling members with `configs` reduces the overhead, while enabling all four optional members adds about 880 tokens. The token counting endpoint estimates the total ahead of time, and the response `usage` gives the exact number.

When the job is to read a page's content, price web fetch first: the browser toolset's default overhead alone exceeds two average fetched pages. When the job calls for screenshots or console output, budget for browser use, and add the separate token costs of any computer use, bash, text editor or custom tools declared alongside it.